Bringing buyer intelligence into Claude, and then acting on it from there, is the stated purpose of one connector plugin in the Claude marketplace. Its description opens with the sentence "Embed complete buyer intelligence directly within Claude, and act on it." That claim belongs to the listing for Common Room, which presents itself with the tagline "Your GTM Copilot" (GTM is short for go-to-market).